A Python developer has fixed a bug in the Computer-Use Demo, the quickstart in anthropics/claude-quickstarts that lets Claude control a desktop computer. Before asking for review, he wants to check style, tidy the layout, confirm that types line up and see the tests pass, and while debugging he would rather rerun just one failing test.

The repository's CLAUDE.md development guide names a command for each check:

```bash
ruff check .
ruff format .
pyright
pytest
```

The first line lints the code and the second formats it, both with ruff. `pyright` does the type checking, and `pytest` runs the tests. To run a single test, he gives pytest the file path and the test name, replacing the placeholders with his own:

```bash
pytest tests/path_to_test.py::test_name -v
```